Once baseline creative output becomes cheap to produce, a piece of work is set apart by its purpose and by what makes it specific. Claude Academy's AI Fluency for Creative Work course draws a conclusion from this: falling production constraints, meaning the baseline costs of Time, Effort and Resources, increase the importance of the Value Lens, which becomes the differentiator.